An engineering manager is asked by his team whether they can add a Claude plugin for subscription plans and usage limits. Before he agrees, he wants to know who stands behind it and whether anyone has confirmed that the maker is who it claims to be.

The Claude Marketplace page for the plugin, Pmitz, answers both questions. It is made by Terpomo Software. Its developer tier is Verified, and the Marketplace explains that label this way: "Verified plugins come from developers whose identity Anthropic has verified." So Anthropic has verified the identity of the developer of Pmitz, and identity is what the label covers.

The same page files Pmitz under two categories, Engineering and APIs. The manager can tell his team the maker's name, Terpomo Software, along with the Verified tier and the two categories under which the plugin is listed.